Priya has just joined a tutoring company as its first backend developer. Her manager wants lessons scheduled through Zoom, and she doesn't want her first experiments touching real students' meetings. She is looking for a single place that explains how to build safely before launch.

Anthropic's knowledge-work-plugins GitHub repository has one. Its partner-built folder holds the Zoom plugin, a Claude plugin for planning, building and debugging Zoom integrations, and the plugin includes a guide titled "Testing & Development Environment". The guide covers four options for development and testing: development app credentials kept separate from production, test accounts, local webhook testing tools and SDK sandbox modes.

It lists two of the plugin's skills as needed. The **general** skill handles app configuration, and the **webhooks** skill handles webhook testing. Priya can find the file at `partner-built/zoom-plugin/skills/general/use-cases/testing-development.md`.